Where should the browser send a developer after sign-in when there is no website to return to? An administrator at a seed-catalog retailer first typed the company server's public address into that field. The retailer's developers need to log in from a terminal to a self-hosted Claude Managed Agents server.

The standard redirect URI to register on the native ("public") application is `http://127.0.0.1/callback`. With it, developers run the plain command:

```bash
./cma-server-admin login https://cma.example.com
```

Some identity providers need another redirect URI, and developers then add the matching `-listen` flag to that command. Microsoft Entra ID pairs `http://localhost/callback` with `-listen localhost:0`. A provider that requires the port pairs a URI such as `http://127.0.0.1:8123/callback` with `-listen 127.0.0.1:8123`.

To see the remaining flags, a developer adds `-h` to the `login` command.